A container image can carry both the glibc and musl platform packages of the TypeScript Agent SDK when it was built with a package manager that ignores npm's `libc` field, such as Yarn 1.x. To get the space back, check which libc the app runs on and delete the other package. For glibc on x64, the command is `rm -rf node_modules/@anthropic-ai/claude-agent-sdk-linux-x64-musl`. Doing this on a development machine doesn't last: the next dependency change makes Yarn put the package back.